**Design note: read commands and write commands for an internal deployments tool (Claude Managed Agents, beta)**

Our command-line tool wraps scheduled deployments, which run an agent on a cron schedule, and deployment runs, the records written for each trigger attempt. The commands fall into two groups that follow the HTTP methods of the API.

*Write group.* All six deployment operations below use `POST`:

| Command | Operation | Path |
| --- | --- | --- |
| `new` | CreateDeployment | `/v1/deployments` |
| `edit` | UpdateDeployment | `/v1/deployments/{deployment_id}` |
| `hold` | PauseDeployment | `/v1/deployments/{deployment_id}/pause` |
| `resume` | UnpauseDeployment | `/v1/deployments/{deployment_id}/unpause` |
| `fire` | RunDeployment | `/v1/deployments/{deployment_id}/run` |
| `retire` | ArchiveDeployment | `/v1/deployments/{deployment_id}/archive` |

The `edit` command changes the configuration of an existing deployment. It differs from `new` by the ID in the path, and its method is also `POST`.

The `retire` command asks for confirmation because archiving is terminal: the schedule stops and the deployment becomes immutable, which rules out a later `edit`. The prompt recommends `hold` to anyone who may want the schedule back, since a pause is reversible.

*Read group.* Both deployment run operations use `GET`:

- `runs` calls ListDeploymentRuns, `GET /v1/deployment_runs?deployment_id=...`. The response is paginated, so the command has to follow pages. Its `--failed` flag adds `has_error=true`, which keeps only failures.
- `show-run` calls GetDeploymentRun, `GET /v1/deployment_runs/{deployment_run_id}`. An operator who starts from a `deployment_run.*` webhook event pastes the value of `data.deployment_run_id` as the argument.

Every command sends `anthropic-beta: managed-agents-2026-04-01` together with `anthropic-version` and an API key.